Rafael's pipeline passes a branch or commit to a check of his claude.ai plugin marketplace. An unset variable once sent an empty string and produced a 400. A shortened commit hash later produced no HTTP error, only a failed report.

Both outcomes follow the rules for `ref`, the optional branch-or-commit parameter of Validate Plugin Marketplace Repository (`POST /v1/organizations/plugin_marketplaces/validate_repository`). A 400 comes back when `ref` is empty, exceeds 255 characters, contains `..`, or has a character other than ASCII letters, digits, `.`, `_`, `-`, `+` and `/`. Any other value that is not a 40-character SHA is read as a branch name. His short hash named no existing branch, so the response was a report with `valid: false`.

Rafael should send full SHAs and omit `ref` when he has no value. This Plugins API endpoint serves Claude Enterprise organizations only, excluding Claude Platform (Claude Console) and HIPAA-readiness-enabled organizations.